The runbook for a board-game publisher's rulebook-translation pipeline has one line reading "AWS timeout: 12 hours." Yet an unattended agent job needed attention well before that mark, and the maintainer suspects the number is wrong.

Claude Platform on AWS, the Anthropic-operated service on AWS infrastructure, has two separate clocks, and the runbook merged them.

The first governs short-term API keys, the alternative to SigV4 request signing. A key lives at most 12 hours, and less when the requested duration or the underlying credential's expiry is shorter.

The second governs Managed Agents sessions. A session can run autonomously, meaning with no user events, for at most 6 hours before it needs reauthentication. Sending any user-role event continues it.

The unattended job met the 6-hour limit, so the runbook needs two lines: 12 hours at most for a short-term key, 6 hours at most for autonomous running.